`clear_at`, `tool_addition` and `tool_removal` share their model support with mid-conversation `role: "system"` messages on the Claude API. The Mid-conversation system messages page lists the models that accept those messages. A model missing from that list accepts none of the three either, and Claude Sonnet 5 is one such model. A harness that switches a conversation to an unlisted model therefore sends a request shape the target does not accept if the history still includes them.